A doctoral student is planning a thesis on a rare disease, and his own lab has very few samples. He wants to know whether larger research collaborations have already gathered genetic data, scans or patient measurements that bear on his question.

The Synapse.org plugin for Claude addresses this need. According to its listing in the Claude marketplace, it lets users "discover and explore scientific datasets from collaborative research projects." The kinds of data that can be searched in Synapse include genomics, imaging and clinical data. The subjects include cancer, neurodegenerative diseases, rare diseases and more, so his topic falls within a named area.

He can add the plugin with "Add to Claude" at claude.com/marketplace/plugins/synapse-org and then search Synapse. The plugin's five tools include one named `search_synapse`.